**Worked Example: Three Jobs with OG Ads Manager**

Suppose a shop owner has added OG Ads Manager, a plugin from the Claude marketplace, and has three jobs to do from Claude. The plugin's listing sets one rule that shapes all three: a change to an ad account, a website or public content is previewed first and applied only after the user confirms, while connection links, support reports and data reads run with no preview.

**Job 1: the Google Maps listing.** The owner wants to check performance insights for the shop's Google Business Profile. The `business-profile` component covers this with Opus Growth, and as a data read it runs without a preview. That component also handles locations, details, hours, categories, services, photos and videos, posts, reviews and replies, and verification.

**Job 2: the website.** The shop's site is hosted on Opus Growth AI Server and needs a redirect. This is work for `ai-server`, and the owner sees a preview because a website is being changed. Blocked paths, headers, zip deployment, rebuilds of Next.js or Vite sites, and building, editing and publishing sites on the user's own hosting server belong to the same component.

**Job 3: Apple Ads.** The last job is adding a negative keyword in Apple Ads, formerly Apple Search Ads. The `apple-ads` component covers keywords and negative keywords with Opus Growth, together with ad accounts, App Store and Apple Maps campaigns, ad groups, and ads and creatives. Since the ad account changes, nothing applies until the owner confirms the preview.